The shape of the work decides which Claude model to pick. A fast answer or a simple rewrite points to a Haiku model. Everyday drafting, planning or going back and forth over a lesson idea points to a Sonnet model. Close reading that has to end in a finished file points to an Opus model. Turning a dense image of a textbook page into a deck and handouts in Claude Cowork belongs to that last group, so the model to select is Opus 5.5.